After a refactor at a custom T-shirt printer, an order for 3 shirts slipped through even though the shop's schema says `minimum: 12`. The TypeScript service has Claude extract quantities from customer messages, and the refactor replaced a Zod definition with a plain JSON schema.

The service uses structured outputs, where the Claude API shapes its response to a schema sent with the request. The Claude TypeScript SDK offers two helpers for this, and they overlap only partly. By default, `jsonSchemaOutputFormat()` transforms the schema exactly as `zodOutputFormat()` does. Checking the response is where they split: `zodOutputFormat()` validates it and `jsonSchemaOutputFormat()` does not. Because `minimum` is a constraint the API doesn't support, nothing flagged the 3.

The shop can go back to `zodOutputFormat()`, or keep the plain schema and test the value itself:

```typescript
const order = response.parsed_output;
if (order && order.quantity < 12) {
  throw new Error("Below the 12-shirt minimum");
}
```